**Q: My November 2026 report by project and cost code works. For December I only bump `ending_at`, yes?**

Move both dates. A request to the Usage and Cost Analytics API covers the range from `starting_at` to `ending_at`, so each month needs a new pair. The November breakdown by claude.ai project and `cost_code` project tag (a beta report for Claude Enterprise organizations) uses these parameters, shown as Python SDK arguments:

```python
starting_at="2026-11-01T00:00:00Z",
ending_at="2026-12-01T00:00:00Z",
group_by=["claude_project_id", "tags.claude_project[cost_code]"],
```

For December, set `starting_at="2026-12-01T00:00:00Z"` and `ending_at="2027-01-01T00:00:00Z"`. The `group_by` list can stay the same, as long as `cost_code` is still the tag key that you want to report on.